**Q: Quick check from someone who has wired up a few calendar APIs: Zoom Calendar updates an event with PATCH on the event's own path, correct?**

Correct. In the Zoom Calendar API, as inventoried by the partner-built Zoom plugin in anthropics/knowledge-work-plugins, `Patchevent` is a PATCH on `/calendars/{calId}/events/{eventId}`. That same path takes GET (`Getevent`) to read the event and DELETE (`Deleteevent`) to delete it from the calendar. One level up, `/calendars/{calId}/events` takes GET (`Listevent`) to list the calendar's events and POST (`Insertevent`) to insert a new one.

```
GET    /calendars/{calId}/events             Listevent
POST   /calendars/{calId}/events             Insertevent
GET    /calendars/{calId}/events/{eventId}   Getevent
PATCH  /calendars/{calId}/events/{eventId}   Patchevent
DELETE /calendars/{calId}/events/{eventId}   Deleteevent
```